**Design note: the `ListenerContext` interface**

Listeners in the email-agent demo (anthropics/claude-agent-sdk-demos) are TypeScript files that respond to email events. They act through a context object with three groups of methods.

```typescript
interface ListenerContext {
  archiveEmail(emailId: string): Promise<void>
  starEmail(emailId: string): Promise<void>
  unstarEmail(emailId: string): Promise<void>
  markAsRead(emailId: string): Promise<void>
  markAsUnread(emailId: string): Promise<void>
  addLabel(emailId: string, label: string): Promise<void>
  removeLabel(emailId: string, label: string): Promise<void>

  callAgent<T>(options: {
    prompt: string
    schema: JSONSchema
    model?: "opus" | "sonnet" | "haiku"
  }): Promise<T>

  notify(message: string, options?: NotifyOptions): Promise<void>
}
```

The first group changes the mailbox. Its seven methods archive, star or unstar, mark read or unread, and add or remove a label. They take string arguments and resolve with no value.

`callAgent` spawns a Claude subagent on demand and is the only method here that resolves with data. Both `prompt` and `schema` are required, `model` is optional, and the result has the caller's type `T`. The demo's Finance Email Labeler example marks its use of this method as applying "when callAgent is implemented".

The last method, `notify`, sends a notification from a message string and optional `NotifyOptions`.

These groups combine in the demo's use cases. For smart categorization, the subagent determines a category and the code applies labels, which `addLabel` does. Sentiment analysis has the subagent detect urgency while the code prioritizes. Content extraction asks the subagent for structured data such as invoices and dates, a shape that `schema` can describe. In decision routing the subagent classifies and the code forwards to the right team, and in summarization the subagent summarizes threads and the code stores the output in a database.